**What comes back after creating a Skill?**

*What does the response look like when the Skill upload succeeds? I need to define a type for it.*

The Claude API's beta Create Skill endpoint (`POST /v1/skills`) responds with a `BetaSkill` object that has seven fields: `type`, `id`, `created_at`, `updated_at`, `display_name`, `latest_version_id` and `source`. The value of `type` never varies for Skills: it is `"skill"`. Both `created_at` and `updated_at` are strings holding ISO 8601 timestamps, recording when the Skill was created and when it was last updated. A 200 response looks like this:

```json
{
  "id": "skill_01JAbcdefghijklmnopqrstuvw",
  "created_at": "2024-10-30T23:58:27.427722Z",
  "display_name": "display_name",
  "latest_version_id": "latest_version_id",
  "source": {
    "type": "custom"
  },
  "type": "skill",
  "updated_at": "2024-10-30T23:58:27.427722Z"
}
```